Priya leads a five-person financial analysis group. Each analyst keeps a separate AI chat open and finishes tasks alone with it, and she wonders whether that is the only way the work can go.

Anthropic's article "Building effective human-agent teams," published June 24, 2026 in its Perspectives category and tied to the product Claude Tag, gives her pattern a name: the "single-player" experience, in which one human works with one agent to accomplish individual tasks. Anthropic says this held even as AI became more capable at complex, long-running work like coding, research and financial analysis, and moved into terminals, IDEs, spreadsheets and decks. The article describes a shift toward a "multiplayer" experience, where humans and agents work together as a team to achieve shared goals, and shares lessons Anthropic learned from working that way.